**Remove Federation Rule Workspace**

Remove Federation Rule Workspace is the Claude API endpoint that removes a workspace from a workload identity federation rule. Its path carries two IDs, `federation_rule_id` for the rule and `workspace_id` for the workspace.

```
DELETE /v1/organizations/federation_rules/{federation_rule_id}/workspaces/{workspace_id}
```

It is the only Federation endpoint that uses the `DELETE` method. An OAuth access token with the `org:admin` scope is required, and Admin API keys are not accepted.